A developer relations lead, Noor, is drafting a career plan for an engineer who works on the Model Context Protocol (MCP). She has drawn the project's roles as a staircase and written "reach the top title in five years" on the last step.

That last step isn't reachable by ordinary advancement. On the MCP Contributor Ladder, Lead Maintainer is a founding role, open only to founders and their successors. It carries administrative rights on all repositories and infrastructure, and its authority is defined in MCP's Governance document.

Noor's plan can include Member (2-3 months of active participation at minimum) and Maintainer (at least 6 months as a Member). Core Maintainer, which has administrative rights on all repositories, comes by invitation after sustained Maintainer contribution.